**A short workspace list, but the federation rule works everywhere**

Trimming a federation rule's `workspace_ids` restricts nothing while the rule applies to all workspaces. Adding or removing `anthropic_federation_rule_workspace` resources in the Anthropic Terraform provider rewrites the list without changing where the rule is enabled, and the same goes for outside edits. The argument responsible is `applies_to_all_workspaces = true`. Switch it off and give the rule its own workspace in the same apply:

```hcl
applies_to_all_workspaces = false
workspace_id              = "wrkspc_00000000000000000000000"
```

Review `workspace_ids` as well, since every workspace on it keeps the rule, possibly more than the one named here.